The webhooks skill and the zoom-rest-api skill are the two skills that the partner-built Zoom plugin for Claude lists as needed for its QSS monitoring use case. QSS is Zoom's Quality of Service Subscription, a near real-time quality telemetry feed. In that use case, webhooks covers receiving QSS events, while zoom-rest-api covers the QSS API endpoints. The plugin lives in Anthropic's knowledge-work-plugins GitHub repository.